Create Tunnel Certificate, a deprecated beta endpoint of the Claude Admin API, can be called with curl as shown here. The command posts a JSON body with `ca_certificate_pem` to the MCP tunnel identified by `$TUNNEL_ID`, sends the required `mcp-tunnels-2026-05-19` beta header and passes `$ANTHROPIC_API_KEY` as a bearer token. The certificate text is an illustrative placeholder.

```bash
curl https://api.anthropic.com/v1/organizations/tunnels/$TUNNEL_ID/certificates \
    -H 'Content-Type: application/json' \
    -H 'anthropic-version: 2026-10-21' \
    -H 'anthropic-beta: mcp-tunnels-2026-05-19' \
    -H "Authorization: Bearer $ANTHROPIC_API_KEY" \
    -d '{
          "ca_certificate_pem": "---BEGIN CERTIFICATE---\nMIIBexampleEXAMPLEexampleEXAMPLEexampleEXAMPLEexampleEXAMPLEexa\n...illustrative placeholder, not a real certificate...\n---END CERTIFICATE---\n"
        }'
```